**Session listener in the Zoom Video SDK Android join example: before the join call, correct?**

Correct. The Android join example in the Zoom plugin's Video SDK skill, part of the partner-built plugin in the anthropics/knowledge-work-plugins repository, places the listener between initialization and joining. It calls `videoSdk.initialize(initParams)`, confirms that initialization succeeded, registers the listener, and then joins:

```kotlin
val initResult = videoSdk.initialize(initParams)
check(initResult.isSuccess) { "SDK init failed" }

videoSdk.addListener(sessionListener)

val joinResult = videoSdk.joinSession(
  sessionName = sessionName,
  userName = userName,
  token = token
)
```

So the listener has two neighbours in the sequence. It is added only after the initialization check passes, and it is already attached by the time `videoSdk.joinSession(...)` runs.